**Q: MCP tool results in Claude API responses are just strings, aren't they? My handler treats `content` as text.**

They can be strings, but that is only one of two forms. In a Claude API beta Messages response (`POST /v1/messages`), the `content` of an `mcp_tool_result` block is either a string or an array of text blocks and image blocks. An image that the MCP tool returned has `type: "image"` and a `source` that is a base64 image source. When an image is left out, a `text` block takes its place in the array.

The block has two more fields: `tool_use_id`, a string, and `is_error`, a boolean that defaults to false. The string form looks like this:

```json
{
  "type": "mcp_tool_result",
  "tool_use_id": "<tool use id>",
  "is_error": false,
  "content": "3 open issues"
}
```